The `/ship` command was announced by Anthropic on November 23, 2026 as rolling out in Claude Code, alongside the Claude Ship beta. When a change is finished, Claude opens the pull request, reviews it, and works on feedback and failing checks while the user's session stays open. Monitoring isn't available on native Windows.